An office manager at an architecture firm keeps a spreadsheet of new hires and asks a developer which columns are needed to bring these people into the firm's Claude organization automatically. Two columns are enough. A minimal request body for the Claude API's Create Invite endpoint (POST `/v1/organizations/invites`) contains only `email` and `role`:

```json
{"email": "user@example.com", "role": "user"}
```

The role `user` is accepted by Console and API organizations and by Claude Enterprise organizations alike. A third field, `rbac_group_ids`, is optional and can be left out. It lists RBAC group IDs, up to 100, to assign to the user once the invite is accepted. A non-empty list is accepted only for a Claude Enterprise organization with RBAC groups, and the key must carry the `write:rbac_groups` scope.